During code review at a podcast-production platform, someone notices that a new report reads the wrong one of two similar three-letter fields. The author wanted each studio's approval state and picked `programs.edc` from the customer record.

The platform offers Enterprise Frontier Safeguards (EFS) to its customers on Claude Platform, and `programs.edc` doesn't apply to that arrangement. It reports Enterprise Data Controls, which a platform can't offer to its customers. Nothing in the report should depend on it.

The field to read is `programs.efs` (`Programs.Efs` in C# and Go), found on the studio's user profile when it's retrieved with `GET /v1/user_profiles/{id}`. Its `status` is `pending`, `active`, or `rejected`, and its `features` field says what the approval covers. The report has to retrieve profiles one at a time, since listing user profiles returns `programs.efs` as `null`.